**Q: Where exactly should my starter text stop so that Claude Opus 4.5 writes the option letter before anything else?**

Stop it immediately before the letter. With the Messages API Python SDK, add an `assistant` message, called a prefill, after the question:

```python
import anthropic

message = anthropic.Anthropic().messages.create(
    model="claude-opus-4-5-20251101",
    max_tokens=1,
    messages=[
        {
            "role": "user",
            "content": "What is Latin for ant? (A) Apoidea, (B) Rhopalocera, (C) Formicidae",
        },
        {"role": "assistant", "content": "The answer is ("},
    ],
)
```

The open parenthesis makes the letter the next thing Claude writes. Using `max_tokens=1` fits only a one-letter answer, and the response ends with `stop_reason` set to `max_tokens` because it's cut after one token. Raise the limit for anything longer. Claude Opus 4.5 is deprecated on Anthropic-operated platforms, and its recommended replacement doesn't accept a prefill.